**Retail or travel: which Claude for commerce example should I read first? I care about SQL analysis, but my rates also change by date.**

Read both, because the two topics are split between them. In the retail example of the open-source Claude for commerce blueprint, the merchant portal has the analysis delegate (an optional runner of read-only queries) over a SQL view, along with a daily digest, staged restocks, and listing fixes. Its storefront offers search, comparison, plans, cart, checkout, and memory over the built-in components. Date handling is in the travel example: date-bound inventory and an itinerary component in the storefront, and an occupancy calendar and date-window rate moves in the merchant portal. Both run over fictional data.